**Sampling plan: choosing conversations for a preserved-thinking capture set**

*Product in this example: a coding assistant on the Claude API using Claude Sonnet 5.5. It compacts long sessions, lets users connect plugins and restores saved sessions.*

**Purpose.** Under preserved thinking, the `signature` on a `thinking` block binds it to the system prompt, tools and earlier messages. The set must expose any place where the assistant rewrites those between requests.

**Size.** Ten to thirty conversations suffice, and this plan takes twenty. The same files later act as the test slice that is replayed against the API.

**Required coverage.** Three kinds belong in the set wherever a product has them, and this one has all three:

| Kind of conversation | Source in this product |
|---|---|
| Long enough to trigger compaction or truncation | An extended refactoring session |
| Plugin or tool connects mid-session | A user enables a plugin after several turns |
| Resumed from storage or after a restart | A saved session is reopened |

Ordinary sessions fill the remaining slots.

**Contents and layout.** Each conversation gets its own `.jsonl` file, and each line is one request body. No request is skipped, send order is kept, and the JSON matches what crossed the wire, including unmodified `thinking` blocks and `signature` values.

**First analysis.** The script `prefix_diff.py` compares consecutive requests in a file:

```text
python3 prefix_diff.py captures/conversation-0001.jsonl
```

**Handling.** The files stay unredacted, because the check compares bytes and any masking would invalidate the result. They are kept out of version control along with any eval set built from them, processed only on a machine that may hold the data, and removed at the end. The output of `prefix_diff.py` is also withheld from sharing, as its attribution lines quote the content that changed.